The tres-export-3rd-party-contacts skill in the TRES Finance plugin for Claude Code does not filter out the zero address. If `0x0000000000000000000000000000000000000000` appears among the unidentified addresses, it is included in the exported workbook. The reason given by the skill is that the user may still want to label it as "Burn Address" or something similar.